# Decision Guide: Matching a Task to a DevExpress Office & PDF File API Skill

DevExpress Office & PDF File API is a Claude marketplace plugin whose skills each target a DevExpress library for .NET. The questions below lead from a task to one of four of those skills.

**Does the application need to produce a barcode image?** Choose `devexpress-office-file-api-barcode`. It is for .NET applications built on the DevExpress Barcode Generation API, which generates barcode images programmatically. The formats named for it include QR codes, Data Matrix, Code 128, EAN, UPC, PDF417, Aztec and GS1.

**Is the output a large Excel report?** Choose `devexpress-office-file-api-excel-export`. It works with the DevExpress Excel Export Library, which generates Excel files by streaming and keeps a low memory footprint. The skill is meant for jobs such as big reports and writing rows sequentially, one after another.

**Does the text of a Word document need proofreading, translating or transforming?** Choose `devexpress-office-file-api-ai-powered-extensions`. It covers the DevExpress AI-Powered Extensions for Office File API, which add document processing powered by NLP (natural language processing).

**Must a PDF be secured or printed with the new API?** Choose `devexpress-office-file-api-pdf-new`. It creates, loads, modifies, secures and prints PDF documents using the new `DevExpress.Docs.Pdf` API. In the words of the plugin's listing, that API is "a modern object-oriented DOM approach for .NET", where DOM means document object model.

One name can mislead here: PDF417 is a barcode format and belongs to the barcode skill.